**Q: `startShareScreen` failed with `INVALID_OPERATION` and a reason mentioning an extension. Zoom Video SDK for Web. What's going on?**

According to the example in the Zoom plugin's screen-share guide, that combination means a Chrome extension is required, which applies to legacy browsers. The example recognizes the case by two conditions together: `error.type` equals `'INVALID_OPERATION'`, and `error.reason` includes the string `'extension'`. The link for installing the extension is on the error object as `error.extensionUrl`.

```javascript
try {
  await this.stream.startShareScreen(canvas, {
    audio: true,
  });
} catch (error) {
  if (error.type === 'INVALID_OPERATION' && error.reason?.includes('extension')) {
    // Chrome extension required (legacy browsers)
    console.log('Install extension from:', error.extensionUrl);
  }

  throw error;
}
```

After logging the link, the example rethrows the error to its caller.